"Read-only access sees everything" is what a new hire at a car-parts catalog was told. Yet her request to view which encryption keys the company has registered comes back as HTTP 403.

Her role, `roles/claude.viewer`, covers `get` and `list` permissions on workspace resources. In Claude Models on Google Cloud (Anthropic managed), encryption key registrations belong to the Anthropic organization, and five IAM permissions manage them:

```
externalKeys.create  POST   /v1/organizations/external_keys
externalKeys.list    GET    /v1/organizations/external_keys
externalKeys.get     GET    /v1/organizations/external_keys/{external_key_id}
externalKeys.update  POST   /v1/organizations/external_keys/{external_key_id}
externalKeys.delete  DELETE /v1/organizations/external_keys/{external_key_id}
```

Among the three predefined roles, `roles/claude.admin` alone includes them, and that holds for the two read-only ones as well. Moving her to `roles/claude.user` would change nothing. She can ask an Admin to run the lookup, or be granted Admin, which also lets her create, update and delete registrations.